**Q: Does having Zero Data Retention on Claude Platform on AWS automatically cover every model? I thought I could switch to `claude-opus-5-6` without checking anything.**

A Zero Data Retention (ZDR) arrangement might not extend to all models, so check before calling Claude Opus 5.6. That model belongs to a group called Covered Models, which require 30-day data retention unless the organization qualifies to use them under ZDR. Your Anthropic account representative can tell you whether yours qualifies. If the answer is no, workloads that depend on ZDR can stay on a model that lacks the 30-day requirement. Claude Platform on AWS applies the same data retention policy as the first-party Claude API.